**Multi-region endpoints: `"us"` and `"eu"`**

Multi-region endpoints on Claude Models on Google Cloud (Google managed) send requests to any region within one broad geography. The region value `"us"` covers the United States and has the host `aiplatform.us.rep.googleapis.com`. The region value `"eu"` covers the European Union and has the host `aiplatform.eu.rep.googleapis.com`. This endpoint type is meant for data residency within a broad geography together with higher availability than a single region gives.